Dmitri maintains the help center for a software company, several hundred articles in all. His latest Ahrefs crawl suggested many places where one article could link to another. He doubts that every suggestion makes sense, and he worries that some point to duplicate versions of a page instead of the preferred one.

The `ahrefs-internal-links` skill covers both worries. It belongs to Ahrefs Skills - Automations.app, a plugin of twelve read-only Agent Skills in the Claude marketplace on claude.com. The skill reviews Ahrefs Site Audit Link Opportunities using two kinds of check: relevance checks and canonical destination checks. Relevance addresses whether a suggested link makes sense. A canonical destination is the preferred URL for a page, so the second check addresses his concern about duplicates.

Since the skill is read-only, adding the links stays with Dmitri. He starts from "Add to Claude" on the plugin's listing.